A developer of a contract-review service wants to save the plan that her agent wrote for splitting 300 agreements among helper agents. She has searched every event stream and SDK method for it and found nothing.

Her search failed because Claude Managed Agents (beta) does not expose that plan. With dynamic workflows, the agent writes a workflow, a plan of phases carried out by agents in their own threads, and starts a run with it. The API returns the workflow on no stream and no endpoint, so a client cannot fetch it.

Her code can still record the names and descriptions of the run and its phases from `workflow_run.created`, plus what the workflow gave each thread. To see the workflow's text, she asks the agent to print it after the work is done, which is a paid turn in the session.